A computer science student prototyping a Zoom Phone app has noticed that some permission strings end in `:admin` or `:master` while others have no ending at all. She wants to know where the short ones are available.

In the granular scopes reference of the partner-built Zoom plugin for Claude, the pattern differs by table. Every scope in the Call Queues table and in the Carrier Reseller table ends in `:admin` or `:master`; neither table lists an unsuffixed variant. The Call Logs table does list unsuffixed scopes, on endpoints that act on a user's call logs, call history or AI call summary. Those are `phone:read:list_call_logs`, `phone:delete:call_log` and `phone:read:ai_call_summary`.

If her prototype reads a user's call logs, a plain scope is listed. If it creates a call queue, she chooses between `phone:write:call_queue:admin` and `phone:write:call_queue:master`.